**Recognizing output that was already shown**

Some increments in a stream from the beta Claude Messages API repeat output that the response returning the token had shown already. A client can recognize such an increment by a boolean flag set to `true` on the `content_block_delta` event, which is the event that carries a block's `delta` and `index`. The flag is optional, and its name is `replayed`.